Code that parses a failed Slack channel setup in the Claude Tag API, a beta open only to Claude Enterprise organizations, needs two values: what went wrong and which channel was set up. Both are nested under `error.details`. In the response below, the message says that the model setting was rejected, `slack_channel_id` identifies the new channel, and `error_code` is `slack_channel_set_up_settings_refused`.

```json
{"type": "error", "error": {"type": "invalid_request_error", "message": "settings.model: must be a model the organization is offered", "details": {"error_code": "slack_channel_set_up_settings_refused", "slack_channel_id": "slch_011CZkZmRt4vNq8sHbYw2KdX"}}, "request_id": "req_018EeWyXxfu5pfWkrYcMdjWG"}
```